**"How did our pricing change across these fifteen changelogs?"**

That is a single question, but answering it means a lot of reading. A Claude Managed Agents (beta) Q&A agent can pass the reading to copies of itself and compose the reply from what they report. Fifteen files is far short of the hundreds of documents that would justify leaving dynamic workflows on, so they are switched off and the `system` prompt omits any instruction to start a workflow run. The configuration is a `self` roster, shown here as the Python `multiagent` argument:

```python
multiagent={"type": "multiagent_20261001",
            "subagents": {"type": "enabled", "predefined_agents": [{"type": "self"}]},
            "workflows": {"type": "disabled"}}
```